"Maximizing Value from Claude Code" is an Anthropic webinar, available on demand, about where the tokens in a Claude Code session actually go. It covers three things: what decides the price of a token, what decides how many tokens a user sends, and the handful of habits and settings that separate an efficient session from a wasteful one. The featured speaker is Lydia Hallie, a Member of Technical Staff at Anthropic.